When a list level in the `docx` JavaScript library should display bullets, the string "bullet" is the wrong value for its `format` field. The resume-generator demo in the anthropics/claude-agent-sdk-demos repository includes a docx skill tutorial, `docx-js.md`, that flags this point as critical and requires the library's own constant in that field. The constant is `LevelFormat.BULLET`, shown here in a numbering config entry:

```javascript
{ reference: "bullet-list",
  levels: [{ level: 0, format: LevelFormat.BULLET, text: "•", alignment: AlignmentType.LEFT,
    style: { paragraph: { indent: { left: 720, hanging: 360 } } } }] }
```